The head of a legal department asks why her team should use an AI pass on withheld-document lists if lawyers still have to review the results. The privilege-log-review skill, in the litigation-legal plugin of Anthropic's claude-for-legal repository, states its purpose in terms of where attorney time goes.

A privilege log, the skill explains, has three kinds of entries: the obviously privileged, the obviously not privileged, and the ones that need thought. The skill sorts the first two kinds. It leaves the third kind to the attorney, so that the attorney's time goes entirely to the entries that need judgment.

For her team, that means lawyers open a log on which the clear entries are already sorted and the hard ones are flagged. It remains a first pass, and an attorney reviews every flag.